One in-house lawyer, a few free hours a month, and hundreds of test summaries: those are the review resources at a crop-insurance startup that condenses distributor agreements with Claude through the Claude API. Reading everything by hand after each prompt change isn't possible.

Two judging methods divide the work. In LLM-based grading, an LLM such as Claude evaluates each generated summary against a scoring rubric. The rubric can be tailored to the product's needs and can assess factors such as accuracy, completeness and coherence.

In human evaluation, legal experts assess the generated summaries themselves, in addition to writing reference summaries. This is expensive and time-consuming at scale, so it is often done on a few summaries as a validation check before deploying to production.

The startup runs rubric grading across the test set and saves the lawyer's hours for a small pre-launch sample.